Circumstances can change after a Model Context Protocol (MCP) feature has been marked Deprecated, and the decision can be reversed. Doing so takes a new SEP that supersedes the original deprecation SEP, records what changed, and passes the approval path used for deprecation; the feature MAY then be Active again. Time spent in the first deprecation does not carry over: a second deprecation starts its minimum window before removal at the revision where it takes effect. These restoration rules are set by SEP-2596, created on 2026-04-17.